One developer wants Claude to stop reasoning on a Messages API call, and another is using a setup where reasoning is off by default and wants it enabled. Both reach for the same request field. The first passes `{"type": "disabled"}`, which works only if the chosen model accepts that value; lowering effort is the better first step before disabling. The second simply sets the field to a value the model accepts. That shared field is named `thinking`.